Asked to add a 32-bit build to a Windows meeting app, junior developer Mei already has the 64-bit list of Microsoft support libraries. She would like to know whether she can copy it unchanged.

Almost: two entries differ. In the Zoom Meeting SDK deployment guide for Windows, which belongs to the Zoom plugin in Anthropic's knowledge-work-plugins repository, the x86 list of Microsoft Visual C++ runtime DLLs matches the x64 list with one omission and one addition. The x86 list leaves out `vcruntime140_1.dll` and adds `API-MS-Win-core-xstate-l2-1-0.dll`.

Everything else carries over, including `concrt140.dll`, `msvcp140.dll`, `vccorlib140.dll`, `vcruntime140.dll`, `ucrtbase.dll`, and the files beginning with `api-ms-win-core-` and `api-ms-win-crt-`. Mei makes those two edits, and she also changes the destination, because x86 runtime DLLs go to both `bin` and `bin/aomhost`.